A genetic counselor preparing intake summaries reads three kinds of family statements in referral notes: a clear diagnosis in a parent, a denial of any family history, and a vague recollection about a father's illness. She wants them kept distinct.

The clinical-note-extract skill in Anthropic's anthropics/healthcare repository codes each finding on `presence`, `temporality` and `experiencer`, and its example table covers all three kinds. "Mother with breast cancer." is `present`, `current`, `family_member`. "No family history of early CAD." is `absent`, `current`, `family_member`. "Father may have had Huntington's." is `possible`, `historical`, `family_member`. Each sentence concerns a relative, so `experiencer` is `family_member` throughout. The differences appear on the other axes: the negation makes the CAD line `absent`, and the Huntington's line is both hedged and set in the past.